**Three reasons session disks remain on a Managed Agents cluster**

Leftover session storage in a Kubernetes install of self-hosted Claude Managed Agents can be traced by asking three questions. Can the dispatcher, the component that deletes `/workspace` volumes, reach the server? Does the server accept the dispatcher's environment key? While either answer is no, the dispatcher frees nothing. Finally, did the disk and its files outlast a deletion that went through, or even an uninstall? That behavior comes from a storage class whose reclaim policy is `Retain`.